**`HKLM:\SOFTWARE\Policies\Claude`**

`HKLM:\SOFTWARE\Policies\Claude` is the Windows registry key that holds machine-wide policies for Claude Desktop. A Team or Enterprise administrator first creates it with `New-Item`, then writes each Boolean or integer policy as a DWord value with `Set-ItemProperty`. These commands create the key, leave automatic updates on, and set the forced-restart window for a prepared update to 72 hours:

```powershell
New-Item -Path "HKLM:\SOFTWARE\Policies\Claude" -Force
Set-ItemProperty -Path "HKLM:\SOFTWARE\Policies\Claude" -Name "disableAutoUpdates" -Value 0 -Type DWord
Set-ItemProperty -Path "HKLM:\SOFTWARE\Policies\Claude" -Name "autoUpdaterEnforcementHours" -Value 72 -Type DWord
```